**My Python prototype on Claude Managed Agents uses `always_ask`, and for now I just want to allow whatever the idle event lists. Snippet?**

Put this inside the event loop of your tool confirmation handler, where `stop` holds the idle event's `stop_reason`:

```python
for event_id in stop.event_ids:
    client.beta.sessions.events.send(
        session.id,
        events=[{"type": "user.tool_confirmation", "tool_use_id": event_id, "result": "allow"}],
    )
```

It sends one allowing confirmation per listed ID through the beta API. Use it only if the session has no custom tools and doesn't run in a self-hosted sandbox. With subagents, it can also return a 400 error, because the idle event can reach the primary stream before a listed call's own event. Answering each call whose `evaluated_permission` is `ask` when its event arrives avoids that.